**Checklist: before attaching your own AWS KMS key to a Workspace on Claude Platform on AWS**

The Anthropic Terraform provider's documentation for `anthropic_beta_workspace` sets out the rules for attaching a customer-managed encryption key (CMEK) through a Workspace's `external_key_id` field. These questions cover the rules for Claude Platform on AWS.

**Is the value the key's ARN?** On this platform, `external_key_id` for an AWS KMS key is the ARN of the key.

**Is the key single-Region, and in the right Region?** Your organization's own key must be a single-Region key located in the same Region as the Workspace.

**Which AWS account holds the key?** A key outside the Workspace's AWS account can be attached only by updating an active Workspace.

**Does the key policy use the compartment condition?** If so, add the Workspace's `compartment_id`, the identifier of its encryption compartment, to the policy before attaching. Organizations elsewhere have a separate value that is used during key validation, but Claude Platform on AWS has none. Your key is validated against the Workspace's own value.

**Where will a policy mistake appear?** Validation against the Workspace takes place when the key is attached, so a key-policy problem comes back as an error on the request that attaches it.

**Is this the key you mean to keep?** The `external_key_id` field is write-once. After a key is attached to a Workspace, it can be neither detached nor replaced. Rotation of key material is done on the underlying key in your cloud KMS, and `external_key_id` keeps its value.